**I keep seeing `ZoomMtg` and `ZoomMtgEmbedded`. I assumed `ZoomMtgEmbedded` was Client View. Is that right?**

No, it is the other way round. The Zoom Meeting SDK for web has two view types: Client View uses `ZoomMtg`, and Component View uses `ZoomMtgEmbedded`. The breakout rooms reference in the partner-built Zoom plugin, part of Anthropic's `knowledge-work-plugins` repository, uses this mapping when it asks which view a developer is on. The distinction matters for breakout rooms because that reference warns against assuming the two views offer the same APIs. If your code works with `ZoomMtgEmbedded`, you are on Component View, and any breakout room method has to be confirmed for that view.